Renata runs a small bakery and does her banking from her phone. A customer mentioned that her bank could be connected to Claude, and she wants to know where to find that and whether she has the right page.

Her bank is PicPay, and PicPay has a listing among the plugins in the Claude marketplace on claude.com. The address is claude.com/marketplace/plugins/picpay. She can recognize the page by its title, PicPay, and by the Portuguese tagline underneath: "PicPay. Seu próximo banco." In English, that reads "PicPay. Your next bank."

The page carries an "Add to Claude" option, which opens in a new tab. Below it, Renata will find a short description in Portuguese of what the PicPay plugin does and a list of the tools it offers.